**I'm setting up my first agent with Claude Managed Agents. How do I give it Skills, and is there more than one way?**

Managed Agents gives you two routes for Agent Skills, which are reusable packages of instructions, metadata and optional resources such as scripts and templates.

The first route is on the agent: attach the Skills in the agent's `skills` array. The second is on the session: mount a GitHub repository on the session, and the Skills load from that repository.

Usage differs by product, so don't carry over the Messages API pattern. There, each Skill's `type` and `skill_id` go in `container.skills` together with the code execution tool. In Managed Agents, the `skills` array and the mounted GitHub repository are the options.